**Q: I administer our company's Anthropic account and want to cap spending from a script. Which endpoint does that?**

Use the Set Spend Limit method of the Claude API, which belongs to the beta organization endpoints. You call it with `POST /v1/organizations/spend_limits`. A spend limit is a cap on metered spend for one scope (what the limit applies to) and one period (daily, weekly or monthly).

The scopes you can set depend on your organization type. Claude Enterprise organizations set limits for individual members with the `user` scope. Claude Console organizations set monthly `organization` and `workspace` limits, a capability in an early access preview that you request through your Anthropic account team.